**Our agent hands off between phases: we write a recap ourselves, throw away the transcript, and send the recap plus the next task. Do we need special handling for thinking?**

Not if the recap and the instruction travel together as one user message, with nothing else from the old conversation:

```python
messages = [
    {"role": "user", "content": my_summary + "\n\nNext, draft the release checklist."}
]
```

Claude models with preserved thinking run a prefix check on thinking blocks that you send back, comparing them with the conversation that produced them. This request to the Claude API carries no earlier thinking, so there is nothing to fail, and thinking produced later is valid. A summary written by your code causes trouble when you also keep older turns after it, because their thinking came after messages your summary replaced.